**Who executes the tool when Claude asks for one?**

In a hand-written loop, your code spots Claude's tool request, calls the function and posts the result back. If you would rather only observe the conversation, loop over the SDK tool runner, a beta helper that takes those steps on itself between one yielded message and the next. The PHP below reports each tool call Claude makes and contains no result handling, because the runner does that work automatically.

```php
foreach ($runner as $message) {
    foreach ($message->content as $block) {
        if ($block instanceof BetaToolUseBlock) {
            echo "[Tool call: {$block->name}]\n";
        }
    }
}
```